How small or large can a supporting excerpt be? A developer of a marathon-coaching app needs to know before designing the evidence panel. "How long is Sunday's run?" rests on one line of the training plan, while "why do I taper?" rests on a whole paragraph.

In the citations feature of the Claude API, the answer comes from chunking, the step in which the API divides document contents into pieces. A chunk is the minimum granularity of a citation: the smallest unit Claude can point to. Plain text and PDF documents are chunked into sentences.

Sentence chunks set a floor, not a ceiling. Claude can cite a single sentence, or chain multiple consecutive sentences together to cite a paragraph or a longer passage. One plain text training plan with `citations.enabled=true` serves both questions, so the panel should handle short and long excerpts.